A team that wants one Claude agent helping customers shop in its app, and another assisting whoever operates the store (in-house operations staff or platform sellers), can start from existing open-source code. That code comes as a reference to fork and adapt, with no product support and no hosted version behind it. The blueprint is called Claude for commerce, and it lives at https://github.com/anthropics/commerce-agents.